`.custom("xhigh")` and `.custom("max")` are custom reasoning levels for use with Claude for Foundation Models, the beta Swift package that serves Claude through Apple's Foundation Models framework. The string names a Claude effort level and maps directly to it. These values matter because the framework's own named reasoning levels end at high. Passing one raises effort for a single request only, whereas the `fixedEffort:` initializer argument pins a level for every request. The model in use must accept the level named.